**Q: My MCP App definitely connects, yet Claude still displays blank space where it should be. What else makes an app disappear?**

Look at the height of its iframe. Claude can only show an MCP App whose height is greater than zero, and there are two known ways to end up at zero. One is that the app's container doesn't have any content yet. The other is that your own code reported a zero height, with a call like this:

```javascript
sendSizeChanged({ width, height: 0 })
```

Search your code for that call, then examine the root element. It should have either explicit dimensions or content that gives it some height.